The Anthropic account team is who you notify when a customer-owned bucket in Enterprise Frontier Safeguards (EFS, in beta) stops accepting writes, and you should do it as soon as you notice. The urgency comes from how Sealed Safety Data (prompts, responses, and model reasoning encrypted in Anthropic's format) is handled. Anthropic deletes any of it that never reaches your bucket and doesn't reroute it to Anthropic-managed storage. The same rule applies whether the bucket is on Amazon S3 or Google Cloud Storage.